A build command that Omar ran through Claude Code v2.1.311 finished, yet a download inside it never arrived. He suspects the sandbox cut off its network access and searches his team's OpenTelemetry logs.

The event `claude_code.safety_event` has two `category` values for this. `"sandbox_network"` means the call ran and the sandbox's network proxy refused a connection or request. `"sandbox_other"` is the same, except that no refused target reads as a host name or IP address.

To catch proxy refusals under any `category`, Omar filters for a `sandbox_violation_count` that is present and isn't `"0"`. The count is a string from `"0"` to `"20"`, and refusals are counted for a sandboxed command that finished in the foreground.

Only v2.1.307 through v2.1.311 send the event, and sessions that fetch feature flags stop at their next refresh. Version 2.1.312 and later never send it.